**Review comments on a draft runbook for Claude Code Review setup**

A teammate drafted a runbook for turning on Code Review, Claude's review of GitHub pull requests, from **Organization settings > Claude Ship** on claude.ai. Four lines needed changes.

> "Click Connect in the Connect GitHub dialog."

That dialog doesn't always open. When **Add a repository** appears straight away, the GitHub account is already connected and the step is skipped. When **Connect GitHub** does open, organizations on GitHub Enterprise Server select their instance in the dialog first, then click **Connect** and authorize Claude on GitHub.

> "The Claude GitHub App requests only the permissions a review needs."

This is inaccurate. The requested set is wider than a review uses, because other Claude features such as GitHub Actions share it. Tell the GitHub organization Owner this before they approve.

> "Accept the defaults in the last dialog."

Spell out the checkboxes in **Choose what Claude does on these repositories**. **Code review** stays selected. **Steward** may also be selected; where it can be changed, clear it unless the team wants PR Steward on those repositories too. The step ends by clicking **Turn on**.

> "If you close that dialog by mistake, start over and add the repositories again."

Re-adding isn't needed. Repositories chosen earlier stay added when the dialog is closed without clicking **Turn on**. The remaining action is to go back to the switch under **Review** and use it again to turn Code Review on.